Where does the key go? Kwame, a contractor setting up a request in his HTTP client, has an API key and the URL for reading one Claude Tag network rule, but the authentication field is still empty.

The example request for the Claude API's beta Get Bundle Domain endpoint sends the key as a bearer token in the `Authorization` header. The endpoint, `GET /v1/organizations/claude_tag/bundles/{bundle_id}/domains/{domain_id}`, returns one Bundle Domain, which is a network rule of a Bundle. In curl the header looks like this:

```bash
-H "Authorization: Bearer $ANTHROPIC_API_KEY"
```

Kwame enters the word `Bearer`, a space and then his key as the header's value. Among the endpoint's HTTP 403 error codes are `api_key_scope_missing` and `organization_level_scoped_api_key_required`, which he would find in the response body at `error.details.error_code`.